Tomasz builds a support bot in Ruby with the Anthropic Ruby SDK's beta tool runner, the helper that executes Claude's tool calls and continues the conversation automatically. Halfway through a run he wants to swap the system prompt, so that a billing question gets billing instructions.

The default setup doesn't allow that. A runner created with `client.beta.messages.tool_runner` keeps its conversation in a message thread, and in that mode `system_` and `tools` cannot change during a run. Tomasz needs `thread: false`, which makes the runner send the whole history with every request and lifts that restriction:

```ruby
runner = client.beta.messages.tool_runner(
  model: "claude-sonnet-5-6",
  max_tokens: 1024,
  thread: false,
  messages: [{role: "user", content: "Why was I charged twice?"}],
  tools: [LookupInvoice.new]
)
```

`LookupInvoice` is his own `Anthropic::BaseTool` subclass. A run whose system prompt and tools stay fixed can keep the default thread.